**Checking a service account's workspace membership from a terminal**

From a terminal, three values are enough to read a service account's membership: the workspace ID, the service account ID and an OAuth access token scoped to `org:admin`. Put them in `WORKSPACE_ID`, `SERVICE_ACCOUNT_ID` and `ANTHROPIC_API_KEY`, then run:

```bash
curl https://api.anthropic.com/v1/organizations/workspaces/$WORKSPACE_ID/service_accounts/$SERVICE_ACCOUNT_ID \
    -H 'anthropic-version: 2026-10-21' \
    -H "Authorization: Bearer $ANTHROPIC_API_KEY"
```

An Admin API key placed in the `Authorization: Bearer` header is not accepted on this route. The command calls the Claude API's beta Get Service Account Workspace Member endpoint.